**Q: We've found an MCP gap that lots of financial firms complain about, but none of the Working Groups seems to own it. Is that a dead end?**

No. The Financial Services Interest Group (FSIG) of the Model Context Protocol (MCP) community helps incubate a new Working Group (WG) in this situation. The conditions are that the problem is widely acknowledged and broadly relevant, that it has a clear potential deliverable, and that no existing WG covers it. FSIG then collects three things in support of a proposal: interest from other Interest Groups and the wider community, potential contributors, and a clear problem statement. The proposal itself goes through MCP group governance and follows the group formation rules, so FSIG's role is to build the case for the proposed WG.